`ANTHROPIC_API_KEY`, `ANTHROPIC_AUTH_TOKEN` and an `ant auth login` profile are the three places from which the Claude API Go SDK resolves credentials on its own. The first two are environment variables, and the third is a profile created by running that command. Having one of them available lets `anthropic.NewClient()` build a client with no options passed.

```go
client := anthropic.NewClient()
```